Marisol is building an agent that answers questions about her logistics firm's internal records, and the team has settled on US processing for its model calls. She first guessed at a top-level region argument and a data-center name as the value.

In Claude Managed Agents (beta), the setting is `inference_geo`, and it belongs inside the agent's `model` config, next to `effort` and `speed`. It accepts only `"global"` and `"us"`. With the Python SDK (`anthropic>=0.121.0` for the typed field), she creates the agent like this:

```python
import anthropic

client = anthropic.Anthropic()
agent = client.beta.agents.create(
    name="us_records_analyst",
    model={"id": "claude-sonnet-5-5", "inference_geo": "us"},
    system="You answer questions about the records you are given, concisely.",
    tools=[{"type": "agent_toolset_20260401"}],
    betas=["managed-agents-2026-04-01"],
)
print(agent.model.inference_geo)
```

The value must be allowed by her workspace's residency policy, or the save fails with a 400.